A florist's delivery agent has two kinds of entry in its incident log. In one, a tool call lacked the `address` field and no delivery was scheduled. In the other, the streaming loop threw. The developer assumed both were the same fault and wonders why only one reached the `catch` block.

The agent uses the Claude TypeScript SDK's beta tool runner with `stream: true` and `eager_input_streaming: true`, which streams tool input as it is generated. The runner separates the two cases:

- **Parseable but malformed input**, with missing or mistyped fields: for a `betaZodTool`, Zod validation catches it and `run` is never called. A `betaTool()` JSON Schema tool gets no such check and must validate inside `run`.
- **JSON that cannot be parsed at all**: the `for await` loop rejects.

The second case needs a `try`/`catch` that rethrows API errors and otherwise re-issues the turn on a new runner built from `runner.params`, with a cap on consecutive failures.